**What the side-effect gate allows and forbids**

The side-effect gate is a safety rule for Claude API effort sweeps, in which sample requests are replayed at several `output_config.effort` levels. It applies to any request whose tools mutate real state. Such a request may be replayed against a scratch environment, or after those tools have been stubbed. If neither is possible, the request stays out: the sweep covers only what is safe to replay, and the report states that limit. No effort measurement justifies a production mutation.